**Arm order when matching Claude API errors in Rust**

Rust picks the first `match` arm that fits, so a general pattern written early hides the specific ones below it. With the Claude API Rust SDK, that means guarded patterns precede unguarded ones. The value being matched is a `CallError` if the call itself failed, or a `StreamError` if a stream broke after starting. Import those two from the `anthropic` crate root and `ErrorCode` from `anthropic::error`.

```rust
match err {
    CallError::Api(error)
        if error.error_code() == Some(&ErrorCode::EnforcedSpendLimitReached) => { /* narrow */ }
    CallError::Api(error) => { /* every other error response */ }
    _ => {}
}
```